**Q: I thought Claude Code filtered out MCP tools with broken schemas. So how am I still getting a 400 about an invalid `input_schema`?**

It does filter them. When Claude Code loads an MCP server's tools, it excludes any tool whose input schema would fail the Claude API's validation, so requests normally never include one. The filter isn't absolute, though, and an error such as `tools.N.custom.input_schema: JSON schema is invalid` can still reach you. Two examples:

* Feature flag fetching is on, but the flags haven't arrived. Before v2.1.328, the error could also occur with fetching off.
* The tool's schema uses `$schema` to declare a JSON Schema dialect other than draft 2020-12.

These are examples, not a complete list of causes.